**Where the signed upload URL comes from in Anthropic's samples**

Before Claude can send a user's file to a connector, the MCP server must produce a signed URL and a `requestState` string that Claude returns unchanged on the second call. Anthropic's samples for the experimental `io.modelcontextprotocol/files` extension leave that step to a function that you write, called here in Python:

```python
url, request_state = await create_target(params, ctx)
```

That function is `create_target` in Python and `createTarget` in TypeScript. You also supply the tool listing and the second-call handler, placed above the sample: `list_tools` and `second_call` in Python, or `listTools` and `secondCall` in TypeScript.